An agentic workflow on the Claude API may carry old tool results that you want cleared from the context window, or thinking blocks from previous turns that you want to manage. These needs are narrower than summarizing earlier conversation, which is the job of server-side compaction. The first is served by tool result clearing and the second by thinking block clearing, and both strategies belong to context editing.